`StatusCode`, `Headers` and `RawMessage` are properties of a raw response in the Anthropic C# SDK. The first holds the HTTP status code of a Claude API response, the second holds its headers, and `RawMessage` exposes the underlying `HttpResponseMessage`. You obtain a raw response by placing `WithRawResponse` in front of any HTTP method call on a client or service, which also gives access to the raw body.

```csharp
using Anthropic;
using Anthropic.Models.Messages;

AnthropicClient client = new();

MessageCreateParams parameters = new()
{
    MaxTokens = 1024,
    Messages = [new UserMessageParam { Content = "Hello, Claude" }],
    Model = Model.ClaudeOpus5_6,
};

var response = await client.WithRawResponse.Messages.Create(parameters);
var statusCode = response.StatusCode;
var headers = response.Headers;
var rawMessage = response.RawMessage;
```